**Custom tool results and their authors in Managed Agents**

A custom tool result in a Claude Managed Agents session with async tools can come from a script as well as from your client. This happens when the script's calls can use a credential that the API accepts for sending results, so a result is no proof that anyone approved the call. Timing gives one clue: a result that appears before you send yours is not yours. For a result that appears later, the call ID does not identify the writer.